The maintenance export spec of Anthropic's Claude for Manufacturing plugin defines a file taken from a plant's CMMS (maintenance system). Always required are `work_order_id` (the CMMS's own ID, unchanged), `asset_id` (matching the MES downtime export, or both columns if the systems differ), `asset_name`, `type` (`corrective` / `preventive` / `inspection`, mapped from CMMS types, never blank), `status` (`open` / `in_progress` / `closed`) and `opened_at`. Optional are `failure_mode`, `close_out_note` (verbatim free text mined by `breakdown-diagnosis`), `parts_used` (`part_no:qty;…`), `labor_hours` (decimal hours) and `pm_plan_id`.